**Q: The Property/Segment Performance tab is optional in datapack-builder, correct? And what would it contain?**

Correct, in the sense that it is conditional. The datapack-builder skill in Anthropic's Investment Banking plugin lists Tab 6, Property/Segment Performance, as "if applicable." When the tab is included, it gives a detailed breakdown by business unit, property or segment. Claude is told to cover revenue and profitability by segment, key metrics by location or product, segment-specific KPIs (key performance indicators) and a comparative performance analysis. The tab mixes two formats: revenue and EBITDA are formatted consistently with the workbook's financial tabs, while operational metrics use number format, which carries no dollar sign.